A problem with your sign-in, your plan, or your provider can keep Ultrareview, the Claude Code feature run by `claude ultrareview`, from launching. Those three kinds of reason point to the Ultrareview requirements. To learn which reason applies, look at the text that Claude Code places after the colon in the message beginning `Ultrareview could not launch`.